A newly hired IP counsel at a software company inherits a list of marks and patents and already knows what is due this month. What she lacks is a sense of whether the whole list is in good shape. The portfolio skill in the ip-legal plugin of Anthropic's claude-for-legal repository offers a broader health check for this:

```
/ip-legal:portfolio --audit
```

This is Mode 5 of the skill, and it looks beyond the current month's deadlines at six areas: deadline hygiene, registration gaps, use in commerce (for trademarks only), ownership hygiene, the expiration horizon for patents, and unwatched assets, meaning registered marks missing from the brand watch list. The output is titled "IP PORTFOLIO AUDIT" with the date, and it ends with a numbered list of recommended actions, starting with the highest priority.